The product manager of a virtual trivia night worries that a player who taps the exit button in frustration could shut the game down for every team. She asks the developer whether that can happen.

It cannot, provided players join as participants. In Zoom Video SDK, according to the authorization reference in the partner-built Zoom plugin for Claude, only a host or co-host can call `client.leave(true)` to end the session for all. A participant calling `leave(true)` only leaves themselves.

Roles come from the `role_type` claim in the JWT (JSON Web Token) that each user joins with: 1 yields host or co-host, and 0 yields participant. The developer signs players' tokens with `role_type` 0 and the quizmaster's with 1, so the quizmaster's `client.leave(true)` closes the game for everyone.